**Q: One of my agent's tool calls paused even though I set the policy to auto. I thought that meant auto-approve. Bug in Claude Managed Agents?**

That is expected behavior. `permission_policy: {type: auto}` does not approve everything; it hands the decision on each tool call to the server, and three results are possible. A call the server judges safe is run. A high-risk call is denied. A call the server cannot judge either way is paused, which is most likely what you saw.

Plan for all three when you set `auto` in the `default_config` of `agent_toolset_20260401`. Also check which tool paused. `mcp_toolset` defaults to `always_ask`, the policy for calls a person reviews first, so a waiting MCP call can come from that default instead.